# Troubleshooting Custom Tools in the Claude Agent SDK (Python)

These checks apply to tools ported from the OpenAI Agents SDK to the Claude Agent SDK.

**The handler still looks like the old function.** A `@tool` handler is `async`, accepts one `args` dict, and returns a content structure instead of a bare dict:

```python
import json
from claude_agent_sdk import create_sdk_mcp_server, tool

@tool("check_policy", "Look up the expense policy for a category...", {"category": str, "amount": float})
async def check_policy_claude(args):
    result = {"category": args["category"], "requires_receipt": args["amount"] > 25.0}
    return {"content": [{"type": "text", "text": json.dumps(result)}]}

policy_server = create_sdk_mcp_server(name="expense", tools=[check_policy_claude])
```

**You cannot find the MCP server's process or port.** Neither exists. `create_sdk_mcp_server` produces an in-process MCP server with no subprocess and no network transport. Hand that server, not the function, to the agent through `mcp_servers={"expense": policy_server}` on `ClaudeAgentOptions`.

**The entry in `allowed_tools` is the bare tool name.** Custom tools follow the pattern `mcp__{server_name}__{tool_name}`, with double underscores. For the code above, write `allowed_tools=["mcp__expense__check_policy"]`.

**The agent asks for approval even though the tool is allowed.** As the Claude Cookbook's migration guide (March 9, 2026) explains it, listing a tool in `allowed_tools` makes it available, and `permission_mode` decides whether a call needs user approval. By default a read-only custom tool runs without asking. Tools that write files or run shell commands prompt unless you set `permission_mode="acceptEdits"` or `permission_mode="bypassPermissions"`.